**Q: My understanding is that clinical-note-extract in anthropics/healthcare is a base layer that other clinical workflows build on. Is that right?**

Yes, that is how the skill describes itself. Its SKILL.md calls it "the extraction primitive", a basic building block, and names five kinds of work that sit on it: care-gap reasoning, adverse-event detection, trial-eligibility screening, prior-authorization evidence assembly and registry abstraction. What the clinical-note-extract skill itself does is the extraction underneath them. It turns clinical notes into structured records against a schema the user defines, citing the span of text behind each value and marking absent values with explicit nulls.